A production server whose clock is skewed, or a production environment with different environment variables or a different secret, can break a Zoom Meeting SDK integration that runs fine on a developer's local setup. These are the common explanations that the Zoom plugin's Meeting SDK Signature Playbook, in anthropics/knowledge-work-plugins on GitHub, gives for the failure mode it labels "Works locally but not in prod".